**A call nobody answered after the stream dropped**

When a stream fails and the client reconnects, a tool call can go unanswered if the client looks only at the most recent idle. Claude Managed Agents sessions with async tools can have a call waiting on you during `running`, which that idle might not show. A new stream sends only new events, so earlier ones must come from the event history, which the Python SDK returns through `client.beta.sessions.events.list`. Keep a set of event IDs already handled to avoid launching a call a second time.